Wholly unparseable JSON in a streamed tool input surfaces as an exception, not as a tool call to answer. In the Claude TypeScript SDK, the `for await` loop over `client.beta.messages.toolRunner` (beta) rejects in this case. Sending Claude an error reply is impossible, because the tool call's block was never finished and left no `tool_use_id` behind. That missing identifier rules out an `is_error` result, so the remedy is a capped retry of the turn.

```typescript
try {
  for await (const messageStream of runner) {
    await messageStream.finalMessage();
  }
} catch (err) {
  // No tool_use_id exists here: rethrow API errors, otherwise re-issue the turn
}
```